# Worked example: checking stops against recorded agent runs

A stop is a limit enforced on a Claude API agent from outside the model: a timeout on seconds, a turn cap on model calls, or `max_tokens` on the tokens emitted in a turn. A task cut off by a stop ends with no answer, so the first job is to count how often each proposed stop would have fired on tasks you have already recorded.

The Latency Optimization cookbook in the Claude Cookbook (published November 2, 2026) ran this check for an agent with a 60-second timeout, a 16-call turn cap and a 16,000-token `max_tokens`:

| Model | Task runs | Over 60s | Most calls in a task | Calls at 16,000 output tokens |
|---|---|---|---|---|
| Opus 5.5 | 6,893 | 0 | 5 | 0 |
| Sonnet 5.5 | 2,760 | 0 | 5 | 0 |
| Haiku 5.5 | 5,519 | 0 | 8 | 1 |

Across 15,172 runs, the timeout would have ended none, the busiest task used 8 of its 16 calls, and a single call reached the token cap. The three stops therefore cost almost nothing while capping how long any user waits. This is the pattern to aim for: each stop sits above what healthy tasks need and catches only runaway ones. The application still has to choose what appears when a stop fires, for example a partial answer, a retry, or a handoff.

The agent kept all three stops plus a last-call message, which tells the model that its next call is its last. It skipped two signals, meaning counts the model can see: a task budget (one token allowance shared across the loop) and an elapsed-time clock. Its tasks were short and took few calls, which left the model little to pace.